**The Wingspan plugin for Claude: what it is and what it contains**

Wingspan is a plugin listed in the Claude marketplace at claude.com/marketplace/plugins/wingspan. Its listing describes two kinds of work. The first is asking: a user can question Claude about the contractors they pay through Wingspan, the amounts they owe those contractors, and whatever is holding up a payment. The second is acting: the user can onboard contractors and log payments as drafts. In the listing's words, these changes come "with a preview before anything is written."

The package includes a connector, also named Wingspan, which connects to api.wingspan.app. Eight named components ship alongside it:

1. checking-payments
2. connect
3. creating-draft-payables
4. finding-contractors
5. onboarding-contractors
6. outstanding
7. troubleshooting-connection
8. using-wingspan-tools

Seven of these describe a particular task, such as looking something up, creating a record or diagnosing a problem. The eighth, using-wingspan-tools, is different in kind, because it holds the shared rules that every Wingspan tool call follows. Those rules cover four subjects: ids, paging, previewing a write, and what the tools cannot do. A write here means a call that changes something in Wingspan, as onboarding a contractor or logging a draft payment does. The component's description says to load it before any Wingspan tool call, which puts it ahead of lookups as well as writes.

The preview therefore appears in two places. The marketplace listing names it in the plugin's summary, and using-wingspan-tools includes it among the rules that all Wingspan tool calls share.